Two minutes or fifteen is the choice a user faces at the start of setting up the ip-legal plugin from anthropics/claude-for-legal. Claude puts the question "Quick or full?" ahead of the interview's other questions, in an opening held to 3-4 short lines. The choice is not final, since the opening notes that `/cold-start-interview --full` upgrades the setup at any time. The plugin's `cold-start-interview` skill calls this opening the fork-first preamble.